**Doesn't allowed-tools lock Claude to that list?**

*My Claude Code skill has `allowed-tools: Read, Grep, Glob, Bash`, so I figured Claude couldn't touch files any other way. Then it tried to edit one. Is that a bug?*

That is expected behavior. In an Agent Skill's SKILL.md frontmatter, `allowed-tools` pre-approves tools and does not restrict Claude to them. While your skill is active, Claude can use those four without asking, and every other tool remains available. If the skill's instructions lead it to edit or write a file, that call is handled by your normal permission settings, as any other tool call would be.

Leaving the field out entirely means nothing is pre-approved, and Claude follows its normal permission model for every tool.